A newsroom's technology editor wants to decide how Claude joins conversations, and hopes to make that choice once for the entire Slack workspace instead of channel by channel.

Claude Tag does not take that choice at the workspace level. In the Anthropic Terraform provider (public beta), it is `settings.reply_mode` on the `anthropic_beta_claude_tag_slack_channel` resource, which manages one Slack channel set up for Claude Tag. The attribute sets how Claude takes part in the channel, and it has four nested options: `automatic`, `mention_only`, `always_awake` and `thread`. Each is an attribute with no fields of its own.

Only a channel takes a reply mode. An update of a workspace that sends a value is refused, and a workspace update that sends null changes nothing. The editor therefore sets `reply_mode` in the `settings` of each channel whose mode should be chosen.